A corporate npm mirror that serves Claude Code needs more than the `@anthropic-ai/claude-code` meta package. It must also mirror all eight `@anthropic-ai/claude-code-*` platform packages, such as `@anthropic-ai/claude-code-darwin-arm64`, because those packages carry the native binary for each platform. A registry that lacks them is one of the known causes of the native binary not being found after an npm install.